Rather than improving a comic shop's inventory assistant, its developer has spent the evening building a small web page that renders the assistant's messages and tool calls. That viewer already exists. Each Claude Managed Agents session has a live view in the Anthropic Console, which replaces parsing the event stream during development. Printing the link after creation takes one line of TypeScript:

```ts
console.log(
  `https://platform.claude.com/workspaces/${workspace}/agents/sessions/${session.id}`
);
```

The `workspace` value depends on the API key. `default` is correct only when the key belongs to the organization's Default workspace, and any other key needs that workspace's ID. The session response does not carry the ID, so it comes from the Console URL bar or a config value. A `default` link to a session in another workspace shows "Session not found" and does not redirect automatically.